**Code review: a Python helper that guesses Claude token counts**

The pull request adds this function, which the service calls before sending any text to the Claude API:

```python
CHARS_PER_TOKEN = 3.5

def estimate_tokens(text: str) -> int:
    return round(len(text) / CHARS_PER_TOKEN)
```

**Comment 1: the constant belongs to older models.** Roughly 3.5 English characters per token describes Claude models that predate the newer tokenizer (the component that splits text into tokens). Claude 4.7 and later models, along with Claude Mythos Preview, use that newer tokenizer, and it turns the same text into approximately 30 percent more tokens. On those models the helper will come in low.

**Comment 2: the function has no notion of language.** The 3.5 figure is stated for English. For Claude, the characters covered by a token depend on the language as well as the model, and this service also accepts Spanish and Japanese input.

**Comment 3: `len(text)` measures the wrong unit.** Claude receives characters, but they are encoded into a series of tokens before the model processes them. Tokens are the model's smallest individual units, and one may be a word, a subword, a character, or even a byte in the case of Unicode. They usually stay out of sight when you work at the text level. A function whose purpose is to size the model's exact input is a case where they become relevant.

**Requested change.** Wherever the caller needs an exact number, use token counting, and run it with the model the request will be sent to. If the helper stays for rough display purposes, rename it to show that it approximates English text on models earlier than Claude 4.7, and exclude Claude Mythos Preview as well.